In the Anthropic Terraform provider's `anthropic_beta_claude_tag_slack_workspace` resource, the `enabled` setting says whether Claude is on in a Slack workspace. Leaving it out of `settings` clears the stored value, and the effect can go either way: Claude can turn on in a workspace where it was off, or off in a workspace where it was on. The provider's documentation therefore says to set `enabled` to the value you want.

```terraform
settings = {
  enabled = true
}
```